An equity research associate copies a growth chart from a spreadsheet into a slide. It lands as a thumbnail in one corner, and the rows of numbers behind it come along too.

Both problems appear in the Common Failures table of the pitch-deck skill, part of the Pitch Agent plugin in Anthropic's financial-services GitHub repository. For tiny pasted charts, the solution is to resize the chart to fill the area and to paste the chart only. The skill counts this among its non-negotiable requirements: pasted visuals must fill their designated area. It points to the sizing workflow in its `reference/formatting-standards.md` file for details.

The second failure, source data pasted along with a chart, is prevented at the copying step. Only the chart object should be selected before copying, so the associate's spreadsheet rows stay out of the slide.